`anthropic.BetaManagedAgentsUserMessageEventParamsContentUnion` is the inner of two nested unions that the Anthropic Go SDK (beta namespace) uses for a text user message to a Claude Managed Agents session. A union here is a struct in which the caller sets the `Of...` field for the wanted variant. Values of this inner type fill a message's `Content` slice, with `OfText` set. The outer union, `anthropic.BetaManagedAgentsEventParamsUnion`, fills the `Events` slice, with `OfUserMessage` set.

```go
params := anthropic.BetaSessionEventSendParams{
    Events: []anthropic.BetaManagedAgentsEventParamsUnion{{
        OfUserMessage: &anthropic.BetaManagedAgentsUserMessageEventParams{
            Content: []anthropic.BetaManagedAgentsUserMessageEventParamsContentUnion{{
                OfText: &anthropic.BetaManagedAgentsTextBlockParam{
                    Text: "Review the auth module",
                },
            }},
        },
    }},
}
```